**Q: My guess is that ticket-deflector doesn't even show a refund confirmation when the request has been turned down. Correct?**

Correct. In deny-refund-request.md, the refund-denial example for the ticket-deflector skill in Anthropic's Small Business plugin, the workflow has a step for a refund approval prompt, meaning a confirmation shown before a refund is issued. When the customer's request falls outside policy and no refund is going out, that step is skipped and no prompt appears. The example states the rule and its reason together: "Never show a refund confirmation for a declined request; it invites an accidental yes."